**When Claude Code writes to `.git/` or shell config files without asking**

Writes to `.git/`, `.vscode/`, `.claude/`, shell config files and other previously protected paths began going through with no prompt in Claude Code 2.1.126 (May 1, 2026), for sessions running with one particular flag. A narrower step had come on April 28, 2026, when 2.1.121 dropped the prompts for three folders: `.claude/commands/`, `.claude/agents/` and `.claude/skills/`. Catastrophic removal commands were left out of the bypass and continued to ask, as a safety net. The flag responsible for this behavior is `--dangerously-skip-permissions`.